**I'm new to this and a bit nervous about spending money by accident. If I have the "OG for Google Ads" plugin build a campaign, it won't start running right away, will it?**

You're right, going by what the plugin's listing says. The Claude marketplace listing for "OG for Google Ads: Manage, Audit & Report" states: "New campaigns start paused, and account changes show a preview first." A campaign that you create through the plugin therefore begins in a paused state. The preview covers changes to the account, so you see a change before it is made. Both behaviors are relevant because the plugin works on your live Google Ads account, where the listing says it can create campaigns and ads and change budgets and bids.